For a rough token estimate before retrieving content with Claude, three reference points help. A research paper PDF of 500 kB uses around 125,000 tokens. A large documentation page of 100 kB uses around 25,000, and an ordinary webpage of 10 kB uses around 2,500. All three examples work out to about 250 tokens per kB. They describe typical usage of the web fetch tool, whose Claude API cost consists only of standard token charges.